Support engineers at a music streaming service share a shell alias that they run whenever a listener reports a strange playlist reply. The alias points to an admin tool that was copied to a jump host when the agent servers were first installed. Since the last upgrade, it fails every time.

The alias calls `find-message` in the old admin CLI, the command-line tool for administering self-hosted Claude Managed Agents. That command of the old CLI worked in 0.18.0 and stopped working with release 0.20.0.

The replacement is `cma-server-admin`, which ships in the new release's archive, the `.tar.gz` file used for the upgrade. The team should take it from the 0.20.0 archive, put it on the jump host, and change the alias to use it instead of the old tool.